**Q: Two config questions for self-hosted Managed Agents: how do I point the worker at a different API endpoint, and where does the key for checking webhooks go?**

Both are environment variables that you set yourself, each on the host that plays the matching role.

`ANTHROPIC_BASE_URL` overrides the default API endpoint. It is optional and belongs on the worker host, the machine running the worker for your `self_hosted` environment.

`ANTHROPIC_WEBHOOK_SIGNING_KEY` verifies incoming webhook payloads, and you set it on a webhook handler host.

```bash
# worker host (optional)
export ANTHROPIC_BASE_URL="<your endpoint>"

# webhook handler host
export ANTHROPIC_WEBHOOK_SIGNING_KEY="<your signing key>"
```

Claude Managed Agents is in beta on the Claude API and Claude Platform on AWS.